**What prompts Claude to reach into Outlook or OneDrive, and how to stop it**

Either a request from you or a scheduled task you created can lead Claude to read from Microsoft services such as Outlook and OneDrive. Those are the occasions on which Claude uses its Microsoft 365 connector. Ending the access is possible whenever you choose, by disconnecting. With a personal account, find Microsoft 365 in your connected services and click "Disconnect." Claude then stops reading or changing anything in that account, though the granted permission has to be removed separately on the Microsoft side.